On an Enterprise plan, design systems in Claude start out switched off, which matters when an organization is leaving standalone Claude Design before it closes on December 14, 2026. Someone needs to confirm that both design systems and artifacts are on, and choosing a default design system lets people get the most from artifacts. On Team and Enterprise plans alike, these tasks belong to the organization's owner.